**Spawning teammates in Claude Code without creating a team**

Starting a teammate in Claude Code takes no preparatory step: the Agent tool is called with its `name` parameter, and the session already has a single implicit team. This holds when `CLAUDE_CODE_EXPERIMENTAL_AGENT_TEAMS=1` is set. Passing `team_name` to the Agent tool is allowed but has no effect. The arrangement came with version 2.1.178 (June 15, 2026), the release that dropped the two agent teams tools named `TeamCreate` and `TeamDelete`.